**Q: Who do I ask when a Claude feature quits working after we turn on our own encryption key and no error message explains it?**

Before asking anyone, check whether the change is expected. Customer-managed encryption keys (CMEK) turn some features off, and the one you lost might be among them. There are two separate lists of affected features, one for Claude Platform and one for Claude Enterprise, so read the list for the product you use.

If the feature isn't listed and your problem matches none of the documented CMEK causes, such as key errors, failed verification or a failed attach, contact your Anthropic account team.